While porting a bedtime-story app to AWS, a developer reads about `Converse` in one place and Messages API requests in another, and starts sending both styles to the same address.

On Amazon Bedrock, each API style lives on its own endpoint:

| API | Endpoint | Name |
| --- | --- | --- |
| Messages API, at `/anthropic/v1/messages` | `bedrock-mantle` | Claude in Amazon Bedrock |
| `InvokeModel` and `Converse` | `bedrock-runtime` | Claude on Amazon Bedrock |

The two names differ by a single preposition, so the endpoint name is the more reliable way to tell them apart. The story app already builds Messages API requests for the Claude API, which points to `bedrock-mantle`: it runs on AWS-managed infrastructure and uses the same Messages API shape. Code written around `InvokeModel` or `Converse` goes to `bedrock-runtime`.